**Does reaching Outlook or SharePoint require Cowork?**

A Claude for Government member who wants Claude to search Outlook mail or read OneDrive and SharePoint files can do so from Chat in Claude Desktop, without Cowork and without Advanced file analysis. The member needs only to be signed in to the connection that the administrator has configured. The feature providing this access is the Microsoft 365 connector, which depends on neither of those two capabilities.